**Any reason not to put a throwaway address in the contact email field when activating Anthropic-managed Claude? It's only for the setup link, right?**

It does more than deliver the link. In Claude Models on Google Cloud (Anthropic managed), Anthropic uses the contact address for setup notices and for service notices, so a throwaway inbox means that those messages go unread. The address has one more role, which is conditional: if your organization enables HIPAA readiness, Anthropic records this address with your acceptance of the Business Associate Agreement (BAA). Enter an address that someone reads. Note that it isn't a login for the Claude Console. You can't use an email address to sign in to this organization; people get in by clicking **Open Claude Console** on the Claude page in the Google Cloud console.